**Q: Quick rundown of effort on Claude Fable 5.2, please: levels, default, what it changes.**

Claude Fable 5.2 is the model for demanding reasoning and long-horizon agentic work, and it accepts the full range of effort levels: `low`, `medium`, `high`, `xhigh` and `max`. A Messages API request that doesn't set `output_config.effort` runs at `high`, the API default. Effort determines how many tokens the model spends, and because adaptive thinking is always on for Claude Fable 5.2, it is your main control over three things: how deeply the model thinks, how long the request takes, and what it costs. Anyone using Claude Mythos 5.2 can follow the same effort recommendations.